**I went looking for a `multi_region=True` flag in the Python SDK for Claude on Google Cloud and found nothing. What am I missing?**

The ordinary `region` argument does that job. For Claude Models on Google Cloud (Google managed), you import `AnthropicVertex` and pass a multi-region identifier, `"us"` or `"eu"`, as the region:

```python
from anthropic import AnthropicVertex

project_id = "MY_PROJECT_ID"
region = "eu"  # Multi-region identifier: "us" or "eu"

client = AnthropicVertex(project_id=project_id, region=region)
```

With `"eu"`, requests go to any region in the European Union. Setting `region = "us"` sends them to any region in the United States. On Claude 4.5 and later models, a multi-region endpoint costs 10 percent more than the global endpoint.